Maintainers of an open-source project approve each label change that their triage bot proposes. One clicks "Allow" the next morning, the request succeeds, and the issue never gets its label.

The bot uses a dynamic workflow run in Claude Managed Agents (beta), with threads working through issues in parallel. When the run finishes with a thread, or the run ends, any call from that thread still waiting on the client is void and the server writes no result for it.

Late answers then fail in two ways. A tool result can be refused with a 400. A tool confirmation returns 200, which doesn't mean that the tool ran, so the approval screen shouldn't report success from the status code.

An interrupt is different: afterwards the call might still wait on you. Answer it, or cancel it by denying the confirmation.